**Q: Am I right that Coinbase planned to take AI beyond customer support, even into trading and security?**

Yes, as an area to explore. Anthropic's case study on Coinbase's use of Claude listed four future plans. Coinbase intended to expand personalized support enriched with customer data, apply AI across more business functions, develop custom fine-tuned models for specialized tasks, and explore AI applications in crypto trading, security and product development. These were described as plans at the time of the case study, distinct from the systems that already used Claude: the customer support chatbot, the agent assist tool and the help center search.